Every lens, deposit rule and return deadline is already written into the prompt for a camera-rental shop's chat assistant, built in Python on the Claude API. What the prompt never shows is a reply that the shop would be proud of, and the developer wonders whether one sample exchange would be enough.

The recommended minimum is higher. Once the static content (the fixed company and product information) is in place, add at least 4–5 sample "good" interactions to guide Claude's responses. The order of work matters too: facts first, samples next. Anthropic's car insurance chatbot example, which runs on Claude Opus 5.6, stores five such exchanges in a Python string named `EXAMPLES` in `config.py`. The rental developer can write four or five exchanges of her own, such as a question about weekend rates and one about late returns, and keep them in a similar string.